If Claude Code found an Anthropic credential profile by itself in the configuration directory, the profile's auth mode is `user_oauth`, and its login has expired, running `/login` gets you going. Claude Code ranks a working `/login` above a discovered profile and switches to the claude.ai account. This case is recognizable because the error starts with `Login expired` and offers `/login` first. A profile chosen explicitly through `ANTHROPIC_PROFILE` produces a different opening when it expires: `Anthropic profile login expired`.